Foragers on a mushroom-identification app post comments that sit awkwardly against the house rules, such as remarks about which species ease a stomach ache. The developer has polished the Claude API moderation prompt with the usual prompt engineering techniques, but it still names each forbidden topic in a word or two.

For complex scenarios like this, Anthropic recommends a more advanced strategy: along with listing the unsafe categories (the kinds of content the app prohibits), give Claude a definition of each one and phrases related to it. The prompt then says what a label covers. In Python, a dict holds the pairs, and one line per category goes into the prompt:

```python
unsafe_category_definitions = {
    "Specialized Advice": """Content that contains financial, medical, or legal advice.
        Financial advice includes guidance on investments, stocks, bonds, or any financial planning.""",
}

unsafe_category_str = "\n".join(
    f"{category}: {definition}"
    for category, definition in unsafe_category_definitions.items()
)
```